**Manage marketplaces** is where you remove a Claude plugin marketplace in claude.ai. Go to the plugins page at claude.ai/customize/plugins, select **Add**, then **Manage marketplaces**. Open the menu beside the marketplace and select **Remove**. A dialog titled **Remove marketplace?** lists any plugins that go with the marketplace, and selecting **Remove** there confirms the action and uninstalls them. These steps don't apply to a marketplace whose menu says **Managed by your administrator**, which can't be removed.